`ant apply` comes with usage rules in the CLAUDE.md of the Slack × Claude Managed Agents quickstart (anthropics/claude-quickstarts), the file that instructs Claude on the project. Claude should name the directories rather than pass `.`, and it should add `--yes` because it has no terminal for the confirmation prompt:

```bash
ant apply --yes agents environments
```

Passing `--dry-run` is the alternative when the plan should be shown first.